**We want Claude for Government audit events from all our organizations flowing into our SIEM. A colleague's portal says "Compliance API keys" where I expected "Admin API keys". What's the difference?**

On the **Admin API keys** tab of the tenant admin portal, tenant administrators create and revoke API keys for two purposes. Keys can stream audit events for every organization in the tenant, together with tenant-level activity, to a SIEM or log management system. Keys can also read usage and estimated cost across organizations. Where the tab is named **Compliance API keys**, its keys stream audit events only. Either tab covers your SIEM feed, but reading usage and estimated cost by API key requires the **Admin API keys** version.